**A gateway still blocks MCP sign-in after the header is configured**

Seeing a gateway's error instead of the OAuth authorization page means the browser, which doesn't send headers configured in Claude Code, was stopped; ask the gateway's operator to let the page through without the header. Sign-in also fails at an authorization server on another origin if its gateway requires the header too, and that operator needs to exempt OAuth requests. Claude Code (v2.1.299 or later is required for proxy sign-in) attaches every configured header but `Authorization` to sign-in, token refresh, and token revocation requests bound for the scheme, host, and port in the MCP (Model Context Protocol) server's `url`, called the server's origin.